Even a read-only report on an organization's federation rules, issuers or service accounts cannot be produced with a Claude Admin API key, because the Workload Identity Federation (WIF) endpoints accept none. In an administration shell, the following `ant` CLI commands obtain what these endpoints do require, an OAuth token scoped `org:admin`. The API key variable is unset because the SDK and CLI prefer it over the token. The sign-in also makes `admin` the active profile for other shells until it is switched back.

```bash
unset ANTHROPIC_API_KEY

ant auth login --profile admin --admin
export ANTHROPIC_AUTH_TOKEN=$(ant auth print-credentials \
  --profile admin --access-token)
```